"Active members, by group" is a breadth signal in Claude Enterprise analytics, meaning it measures how widely Claude is used and not how heavily. It shows whether adoption is spread across an organization's groups or concentrated in one. When the number is low for a group, the admin looks at access and awareness: whether the group has Claude, and whether it has been properly enabled.